**Worked example: sorting an agent's context by what can be recovered (Claude API, Python)**

A research agent reads eight review files of roughly 27,000 tokens each, thinks with extended thinking, and exchanges only a few messages with its user. The context grows fast, and the team needs to pick context edits, the Claude API's server-side rules for trimming a conversation.

**Step 1: find the bulk.** Nearly all of the growth comes from `read_file` results.

**Step 2: ask whether it can be fetched again.** It can. With bloat of this kind, tool-result clearing beats compaction (replacing history with a summary) on cost and is lossless, because another call to the tool brings a file back. Had the window been full of dialogue and reasoning that no tool can reproduce, compaction would have been the right fit.

**Step 3: configure clearing.** The request uses `betas=["context-management-2025-06-27"]` and this edit, where `keep` sets how many of the most recent tool results survive each clearing:

```python
{
    "type": "clear_tool_uses_20250919",
    "trigger": {"type": "input_tokens", "value": 30_000},
    "keep": {"type": "tool_uses", "value": 4},
    "clear_at_least": {"type": "input_tokens", "value": 10_000},
}
```

After a firing, older results show only a placeholder, while their `tool_use` blocks still list the paths that were read.

**Step 4: handle thinking blocks.** To clear extended-thinking blocks too, the team adds `clear_thinking_20251015`, which follows the same config shape under its own `type`. Appending it after the edit above would break the ordering rule. When the two are combined, the thinking edit must come first in `edits`, with `clear_tool_uses_20250919` after it.